**Finding the tokens and errors of one model request in a Managed Agents session**

To learn how many tokens a single model request used in a Managed Agents session (beta, Claude API), or whether that request failed, read the event written when it finished. Token counts are in `model_usage`, the error status is in `is_error` (boolean or null), and the finish time is in `processed_at`. The value of `model_request_start_id` points back to the `span.model_request_start` event that opened the request. This closing event has the type `span.model_request_end`, and List Events can return both halves of each pair:

```
GET /v1/sessions/{session_id}/events?types[]=span.model_request_start&types[]=span.model_request_end
```